**Reviewing a PR that adds `fallbacks` to one of our Claude calls. What should I check so the request is properly opted in?**

Check two things on every Messages API request that should use server-side fallback, the feature that reruns a classifier-refused request on another model. One is the `fallbacks` field. The other is the beta `server-side-fallback-2026-07-01`, which has to accompany each request because the feature is in beta. In the Python SDK, the call goes through `client.beta.messages.create`, with the beta named in `betas`:

```python
client = anthropic.Anthropic()

response = client.beta.messages.create(
    model="claude-opus-5-6",
    max_tokens=1024,
    fallbacks="default",
    messages=[{"role": "user", "content": "Explain stack canaries."}],
    betas=["server-side-fallback-2026-07-01"],
)
```

If the PR handles multi-turn conversations, confirm that later requests keep both the beta and `fallbacks`.